python-pptx is the library that the pitch-deck skill's PowerPoint XML Reference, in the anthropics/financial-services repository, names as the tool for most slide construction. The reference says to use it for creating new tables, because it handles cell structure and relationships automatically. It also assigns python-pptx the jobs of adding text boxes, inserting images and most shape creation, and extends the rule to any operation for which python-pptx provides an API.